Lost track of the ID for a contract uploaded to the Claude Files API? In Python you can recover it from the name. Each entry in the file listing carries its name in `filename`, its size in `size_bytes`, and its identifier in `id`, so a loop can match on the first and print the others. The entries come from iterating `client.files.list()`, which walks all pages. This applies to SDK 0.124.0 or later; Amazon Bedrock and Google Vertex AI do not have the Files API.

```python
import anthropic

client = anthropic.Anthropic()

for f in client.files.list():
    if f.filename == "contract.pdf":
        print(f.id, f.size_bytes)
```